An agency account lead, Tomás, plans to invite a client into the project channel his team has used internally for months. Claude has the agency's time-tracking credential there through a bundle, a group of access items.

Sharing the channel through Slack Connect affects who can use that credential. Once Claude Tag is turned on in a channel shared with another company, Claude has the connector credentials from bundles attached directly to that channel, including bundles attached before the channel was shared. It also has those from any bundle attached specifically for Slack Connect channels. Claude can use them for anyone it answers there, including the other company's people.

Before Tomás shares the channel, an admin should check its **Claude's access** table and remove the channel from any bundle that shouldn't be used for the client's people, such as the time-tracking one.